For a first release, the engineer at a garden center wants fewer features, and the store's returns policy text and order system aren't connected yet. In `/scaffold-commerce-agent`, a command of the commerce-builder Claude Code plugin from anthropics/commerce-agents, each role (shopping or merchant) has five flows. By default all five are copied into the project and indexed. A smaller v1 still copies all five but indexes only the chosen subset.

Backend state also decides the index: a flow whose tools sit on a system that is not wired or absent stays unindexed. The command gives two examples. The purchase-research flow opens with `search_policies`, and customer-care needs orders and policy content. With his systems unconnected, both stay unindexed. The plan played back to him lists the flows indexed and the flows copied and unindexed, with the reason.